`client.organization.users.retrieve` is the Anthropic Python SDK method that fetches one member of a Claude Enterprise organization. Its argument is the member's ID, and it sends that ID to the Claude Admin API as `GET /v1/organizations/users/{user_id}`. An Enterprise Admin API key with the `read:members` scope authorizes the call. The returned member exposes fields such as `id`, `email` and `role`.

```python
import anthropic

client = anthropic.Anthropic()

user = client.organization.users.retrieve("user_01AbCdEfGhIjKlMnOpQrSt")

print(f"id: {user.id}")
print(f"email: {user.email}")
print(f"role: {user.role}")
```